**Rust newcomer here. For a Claude Managed Agents session I have an agent ID, an environment ID, a budget and async tools to set. How do I chain all that?**

Think of two halves with `.build()` in the middle. In the Anthropic Rust SDK you start with `SessionCreateParams::builder()`, give it `.agent(&agent_id)` and `.environment_id(&environment_id)`, and call `.build()`. The extra settings, `.async_tools(...)` and `.budget(...)`, are chained after that.

```rust
let params = SessionCreateParams::builder()
    .agent(&agent_id)
    .environment_id(&environment_id)
    .build()
    .async_tools(BetaManagedAgentsSessionAsyncToolsParams::enabled())
    .budget(BetaManagedAgentsBudget::limit(cap));
```

Here `cap` is a `BetaMonetaryAmount` in cents, so `"2500"` means $25.00. Send the finished `params` with the beta call `client.beta().sessions().create(params).await?`. Keep the budget in this chain if you want a cap, as one can't be added once the session is created.